Leila, an operations lead, needs to remove exactly one obsolete group from her firm's Claude Enterprise organization. Writing a program for a one-time task seems excessive, and she already has a terminal open.

A single curl command against the Claude API's Delete RBAC Group endpoint does it. She sets `RBAC_GROUP_ID` to the group's ID and `ANTHROPIC_API_KEY` to her API key, then runs:

```bash
curl https://api.anthropic.com/v1/organizations/rbac_groups/$RBAC_GROUP_ID \
    -X DELETE \
    -H 'anthropic-version: 2026-10-21' \
    -H "Authorization: Bearer $ANTHROPIC_API_KEY"
```

Here `-X DELETE` sets the method, and the API key travels as a Bearer token in the `Authorization` header. Success is an HTTP 200 response whose `type` is `"rbac_group_deleted"`. The RBAC Groups API works for Claude Enterprise organizations only, and a group provisioned by an identity provider (source type `"scim"`) cannot be removed this way while a directory is connected.